Vasara is a read-only plugin for Claude that searches case law and legislation across Lithuania and the EU. Its marketplace listing spells out what read-only means here: the plugin "doesn't create, edit, or submit anything." Using it requires a Vasara account, which can be either a free one or a paid one.